The canva-creator skill in Anthropic's Small Business plugin requires a date check before Claude stages social posts in HubSpot. Ahead of calling `POST /social/posts`, Claude compares each post's `scheduledAt` value, its scheduled time, against the current UTC time. If any post date has passed, Claude surfaces it to the owner and asks whether to skip or reschedule. The skill's example wording is: "The post scheduled for April 30th has already passed. Should I skip it, or reschedule it to next week?"